Confirmation guidance is prompt text that makes Claude Opus 4.6 check with the user before potentially risky actions. Left without it, Claude Opus 4.6 might delete files, force-push, post to external services, or take other actions that are difficult to reverse or that affect shared systems. The guidance draws a line between local, reversible work and everything riskier, as in this opening from Anthropic's sample prompt.

```text
Consider the reversibility and potential impact of your actions. You are encouraged to
take local, reversible actions like editing files or running tests, but for actions that
are hard to reverse, affect shared systems, or could be destructive, ask the user before
proceeding.
```